**I ran the Claude Code installer in my GitLab Bedrock job on `node:24-alpine3.21`, but the `claude` command isn't available afterward. What did I miss?**

Check for the PATH export. The installer places `claude` in `~/.local/bin`, and that directory isn't on PATH in the `node:24-alpine3.21` image. The Amazon Bedrock example job for Claude Code GitLab CI/CD (beta) installs its tools with `apk`, installs Claude Code, and then adds the directory to PATH:

```yaml
before_script:
  - apk add --no-cache bash curl jq git aws-cli
  - curl -fsSL https://claude.ai/install.sh | bash
  - export PATH="$HOME/.local/bin:$PATH"
```

The job uses `aws-cli` to exchange its OIDC token for temporary AWS credentials and `jq` to read them from the response.